**Someone mentioned "automatic" and "explicit" caching for Claude. Are those separate products, and does my model need to be on a special list?**

They are two ways of enabling one Claude API feature, prompt caching, which is supported on all active Claude models. Automatic caching is the easiest route: put `"cache_control": {"type": "ephemeral"}` at the top level of the request body. In the Python SDK:

```python
client = anthropic.Anthropic()

response = client.messages.create(
    model="claude-opus-5-6",
    max_tokens=1024,
    cache_control={"type": "ephemeral"},
    system="You are a helpful research assistant.",
    messages=[{"role": "user", "content": "Tell me about Mars rovers."}],
)
```

Explicit caching moves that field onto individual content blocks instead. You mark at least one block with `cache_control`, creating what is called a cache breakpoint, and you decide exactly where the cached portion of the prompt ends.